**`stop_details.resumption` in a paused response**

`stop_details.resumption` is the field that holds the resumption token when Resumable Messages (beta, Claude API) pauses a turn. The token is what a later request sends so that Claude continues from where it stopped. The `content` field of the same response holds the blocks that are complete. For a response that paused at its output limit, the stop fields look like this:

```json
"stop_reason": "max_tokens",
"stop_details": {
  "type": "max_tokens",
  "resumption": { "type": "available", "token": "Er0BCkYIBxgC..." }
}
```